# Code review: classifying Activity Feed events by leaf index

This Python helper processes events from `GET /v1/compliance/activities` in the Compliance API. It decides whether each event is committed in the Access Transparency transparency log (beta, for eligible customers), where an event's entry is called a leaf.

```python
def status(event):
    index = event["transparency_log_leaf_index"]
    if index is None:
        return "anomaly"
    return "committed"
```

**The lookup raises `KeyError`.** An event with no leaf omits the key instead of setting it to `null`. Handle a missing key and a `null` value identically.

**The type is never checked.** Only `anthropic_access` and `cmek_preserve` events can carry this integer. Other activity types never have it.

**"Anomaly" is too broad.** Two situations legitimately produce an event with no index: the organization was not enrolled in Access Transparency (before enrollment, or between un-enrolling and re-enrolling), or the event was recorded before the log was created. The second includes the earlier history of organizations enrolled before the log was introduced. The unexpected case is an index-less event dated after log creation and within an enrolled period.

**"Committed" is premature.** The index points to a position and proves nothing. Verify an inclusion proof first.

```python
def status(event):
    if event["type"] not in ("anthropic_access", "cmek_preserve"):
        return "not_applicable"
    index = event.get("transparency_log_leaf_index")
    if index is None:
        return "check_enrollment_and_log_creation_dates"
    return "needs_inclusion_proof"
```

Escalate from the last state when the proof remains unavailable long after a signed checkpoint covering that position should have been published.